**At which step do newer sessions lose their files?**

*Halfway through restoring a self-hosted Claude Managed Agents database. The old server is running, and the sandboxes aren't yet. An agent built a report yesterday in a session created after the backup. Too late?*

Not yet, provided you haven't started the sandboxes. That step permanently deletes the `/workspace` files of sessions created since the backup, and having idle cleanup turned off doesn't prevent it.

Copy the session's `/workspace` files to a `.tar` file now, and check that `tar -tf` lists the report. An agent wrote those files, so treat them as untrusted: unpack them in an empty directory and don't run `git` there. Start the sandboxes once you have everything that you want to keep.